A platform team's dashboard charts which Claude model answered each turn in staff conversations. Some assistant rows have a blank model, and the developer is tempted to copy the value from the neighboring row.

Those blanks are intentional. In transcripts from the Claude Compliance API's local session messages endpoint (Claude Enterprise, sessions on users' machines), `model` names the model that served an assistant turn captured from the Claude API, for example `"model": "claude-opus-5-6"`.

The field is `null` on user messages. It is also `null` on any assistant message whose `provenance` field, which describes how content was captured, is set. Client-asserted history, meaning assistant messages the client supplied that match no captured response, and synthetic markers generated by the endpoint were not produced by a model. For unavailable content, the serving model is unknown. The dashboard should count only non-null values and leave the other rows unattributed.